Priya leads a field sales team at a company on the Claude Enterprise plan. She built a reusable workflow for call summaries and wants all forty reps to have it without adding their names one by one.

Sharing a skill with a group does this. A skill is a packaged workflow or capability that Claude can use, and group sharing sends it to every member's **Shared with you** section. Priya can't start until an admin turns on **Share resources with this group** in the sales group's visibility settings. If her company uses custom roles, the **Share skills with groups** capability must also be enabled for her role. The organization's **Share with groups** toggle is off by default, so an admin needs to enable that too. Once these settings are on, Priya can share her skill with the group.